The Claude Team plan on Anthropic's life sciences page includes life sciences plugins and skills, file creation, single sign-on (SSO), central billing and administration, Claude Code, and life sciences guides and docs. The Enterprise plan has everything in Team and adds more usage, HIPAA-ready infrastructure at added cost, an enhanced context window, a Compliance API for observability and monitoring, SSO with domain capture, and custom data retention controls. Usage limits apply.